Timing decides which exception a network fault raises in the Claude Python SDK. With no response received yet, the fault is an `APIConnectionError`; if the cause is that the SDK quit waiting, the more specific `APITimeoutError` applies and belongs first among the handlers. After streaming has begun, a stalled or broken connection comes from the SDK's HTTP library as `httpx2.TransportError`. That last exception passes through an `APIError` handler, so it needs a clause of its own.

```python
try:
    consume_events()  # placeholder
except anthropic.APIError: ...
except httpx2.TransportError: ...
```